**How to build the operating metrics block with the comps-analysis skill**

These steps follow the comps-analysis skill in Anthropic's anthropics/financial-services repository, which guides Claude in building comparable company analyses in a spreadsheet.

1. Lay out the seven core columns of the Operating Statistics & Financial Metrics section: Company, Revenue, Revenue Growth, Gross Profit, Gross Margin, EBITDA and EBITDA Margin. Revenue may be last-twelve-months (LTM), quarterly or annual depending on context, and Revenue Growth is the year-over-year percentage change. Gross Profit is revenue minus cost of goods sold, and EBITDA is earnings before interest, tax, depreciation and amortization.

2. Calculate the two margins as formulas, since the skill always includes them. Each divides a profit figure by revenue, as in its row 7 example:

```excel
Gross Margin (F7): =E7/C7
EBITDA Margin (H7): =G7/C7
```

The skill's "Golden Rule" keeps every ratio simple: something over revenue, or something over another value from the same sheet.

3. Color the text in the data rows by its origin. Under the default formatting, hardcoded inputs are blue and formulas are black, unless the user's preferences or template call for something else.

4. Skip exactly one row after the last company to separate it visually from what follows. Do not insert a "SECTOR STATISTICS" or "VALUATION STATISTICS" header row.

5. Add five statistics rows for every comparable metric, meaning ratios, margins, growth rates and multiples. The skill writes them for an example range:

```
- Maximum: =MAX(B7:B9)
- 75th Percentile: =QUARTILE(B7:B9,3)
- Median: =MEDIAN(B7:B9)
- 25th Percentile: =QUARTILE(B7:B9,1)
- Minimum: =MIN(B7:B9)
```